**Claude Code: "Unable to connect to API" and related messages**

`Unable to connect to API` is a network error in the Claude Code error reference. So is `Unable to connect to API (INVALID_PURPOSE)`, as well as `INVALID_PURPOSE` appearing during setup or `/login`. Five further messages share the network classification, and each carries an error code in parentheses: `Connection refused —`, `Can't reach the API server —`, `No internet route —`, `Couldn't connect through your proxy`, and `Connection dropped`.